**A maintenance task for the key's last 60 days**

Somewhere in the final 60 days of the environment key that the Helm charts created, a self-hosted Claude Managed Agents cluster needs a new key stored and the dispatcher reading it. Change into the top directory of the archive for the release that is installed. Store the key by upgrading the server chart:

```bash
helm upgrade cma-server kubernetes/server/chart --namespace cma-server -f cma-server-values.yaml --wait
```

The dispatcher picks up that key through a restart of the `cma-dispatcher` deployment:

```bash
kubectl -n cma rollout restart deployment/cma-dispatcher
```